Speed and cost rank as a top priority when customers apply an AI product to enormous amounts of content, which is how Box described the use of Box AI. Comparing models in its own evaluations, the company found answers 40% less verbose with no loss of accuracy, and token use at a third of the Opus 5 level, from Claude Opus 5.5. Anthropic quotes these findings on its Claude Platform page.